**My director keeps asking me to prove that our Claude Code spend on Google Cloud is producing something. I have usage numbers, but on their own they don't convince anybody. Does the cost and ROI webinar suggest what to compare them with?**

It does. "How to control costs and show ROI for Claude Code on Google Cloud" teaches how to show the return on a Claude Code on Google Cloud investment by connecting usage data to productivity signals, meaning measures of the engineering work produced. The webinar gives three examples of such signals: commits, pull requests and cost per commit. Usage data is linked to these outputs so that the return on the investment can be shown.